Support staff at a bike retailer use an agent on the Claude API to look up orders and draft answers. The developer added a timeout for the worst runs, yet the ordinary lookup feels as slow as before.

That result is expected. A stop such as a task timeout, set above what healthy tasks need, rarely moves the median or p90 time and is judged on the worst case. Two prompt changes aim at the typical task as well as the slow tail: telling the model that time matters, and showing it the elapsed time.

The developer can state that time matters and show the elapsed time, against any limit, appended after the newest user message. Earlier content stays untouched so the cached prefix still matches. Pressure to finish can cost quality, so the change needs an eval run.